`computer_toolset_20260801` and `browser_toolset_20260801` are the Claude API toolset entries for computer use and browser use, respectively. Neither accepts `strict: true`, the setting that enables strict tool use and makes Claude's tool inputs follow a JSON Schema. A request that sets it on either of the two entries is rejected.